**Q: Why does every Claude Go snippet loop over the response? One question, one answer, one string, no?**

The Claude API Go SDK delivers the reply as a list of content blocks in `response.Content`, where `response` is the value returned by `client.Messages.New`. Each block has a type, so the code visits the blocks in turn and handles each according to its type:

```go
for _, block := range response.Content {
    switch variant := block.AsAny().(type) {
    case anthropic.TextBlock:
        fmt.Println(variant.Text)
    }
}
```

`block.AsAny()` returns the block's concrete variant, which Go's type switch can then inspect. Under `case anthropic.TextBlock:`, `variant` is a text block and `variant.Text` holds the words to print. Blocks of any other type match no case in this switch and are skipped.